A Case file is what Enterprise Frontier Safeguards (EFS) on Amazon Bedrock delivers when automated review finds possible misuse of Claude. It shows up in the storage bucket under `review-cases/` and lists the flagged transcripts. The party that holds the bucket should read those transcripts, investigate the Safety Case, and save a response at `review-responses/CASE_ID.json`, replacing `CASE_ID` with the Case's ID. The response is due within 7 calendar days of the Case's arrival.